To report which resource it could not find, a Model Context Protocol (MCP) server echoes the requested URI in its JSON-RPC error. The place for it is a `uri` key inside the error's `data` field:

```json
"data": {
  "uri": "file:///nonexistent.txt"
}
```

MCP proposal SEP-2164 (created 2026-01-28, status Final) sets this at SHOULD strength, weaker than the MUST that it attaches to the `-32602` (Invalid Params) code. The proposal is a historical record, so implementers check the current MCP specification and changelog for binding rules.